The business development lead asks an in-house attorney for a quick confidentiality agreement so that talks can begin with a company that sells a rival product. The email hints that the talks might lead to an acquisition.

The attorney could run `/legal-response nda`, from the legal-response skill in Anthropic's Legal Productivity Plugin. Before drafting, the skill has Claude check the NDA request against four escalation triggers, meaning conditions under which a templated response should not be used:

- The counterparty is a competitor.
- The NDA involves government classified information.
- The business context suggests the NDA is for a potential M&A transaction.
- The request involves unusual subject matter, such as AI training data or biometric data.

Here both the competitor trigger and the M&A trigger are present, so the skill's instruction to Claude is to stop, alert the attorney and offer only a draft marked for counsel review.